On macOS, a developer who wants the Claude API in a terminal can pick between a curl script and `brew install anthropics/tap/ant`. The curl script also covers Linux and Windows Subsystem for Linux (WSL), and building from source with `go install` is a third possibility. All three deliver the same tool, the `ant` CLI. To verify the result afterward, run:

```bash
ant --version
```